# Review questions before adding a server to the MCP connector

These questions cover credentials, trust and tool volume for the MCP connector, the Messages API beta that calls remote Model Context Protocol (MCP) servers.

**1. A server requires OAuth. Where does the credential go, and when must it exist?**

The access token goes in `authorization_token` inside that server's definition in `mcp_servers`. It has to be obtained through the OAuth flow before the API call, and the developer refreshes it as needed.

**2. How can a developer get a token for a quick test?**

On a machine with Node.js, `npx @modelcontextprotocol/inspector` launches the MCP inspector. The developer picks **SSE** or **Streamable HTTP** as the **Transport type** and enters the server URL. Clicking **Open Auth Settings** and then **Quick OAuth Flow** leads to the authorization screen. After authorizing, the developer clicks **Continue** until the inspector shows **Authentication complete**. The resulting `access_token` value is pasted into `authorization_token`.

**3. The server returns screenshots under `mcp-client-2026-11-21`. Can application code screen them before Claude sees them?**

It cannot. An image from an MCP server arrives at Claude first, and it may contain text intended to steer Claude, which is indirect prompt injection. Only trusted servers should be connected.

**4. The new server brings the total to dozens of tools across several servers. What is worth considering?**

Turning on `defer_loading` for the toolset, used with the Tool search tool, means only the tools relevant to a query are surfaced. The toolset entry looks like this:

```json
{
  "type": "mcp_toolset",
  "mcp_server_name": "example-mcp",
  "default_config": {"defer_loading": true}
}
```